**Deciding where a piece of command documentation goes**

A tutorial, an install step, a usage example and an implementation note for a Claude Code slash command each have a different home. Tutorials go in separate docs, along with detailed guides and API reference. Install steps go in the README with configuration and troubleshooting. Usage examples stay in the command file next to core usage and inline explanations, while implementation details for maintainers are written as comments. The command-development skill in the plugin-dev plugin defines this four-way split.